**Passing `JsonSchemaLocalValidation.NO` to `outputConfig`**

As the second argument of `outputConfig`, `JsonSchemaLocalValidation.NO` disables the schema check that the Claude Java SDK runs locally for structured outputs.

```java
import com.anthropic.core.JsonSchemaLocalValidation;

MessageCreateParams.builder()
    .outputConfig(BookList.class, JsonSchemaLocalValidation.NO)
```

`BookList` is the class that the schema is derived from. The option is meant for compatibility issues: an outdated SDK version might reject a schema locally that the API's remote validation accepts. The API still validates the schema when it receives the request.